The Zoom plugin, kept in the `partner-built` folder of Anthropic's knowledge-work-plugins GitHub repository, is a Claude plugin for planning, building and debugging Zoom integrations. Among its files is an environment variables reference for the Android Meeting SDK, stored at `skills/meeting-sdk/android/references/environment-variables.md`. It lists six variables, each with whether it is required, what it is for and where to find its value:

```
ZOOM_SDK_KEY
ZOOM_SDK_SECRET
ZOOM_MEETING_NUMBER
ZOOM_MEETING_PASSWORD
ZOOM_ROLE
ZOOM_ZAK
```